**The Resource check**

The Resource check is the last validation step for an identity assertion, the signed JWT in Enterprise Managed Auth for Claude connectors (Team and Enterprise plans). Every value in the `resource` claim must fully match the `resource` published by one of the developer's MCP servers, staging servers included. The token request's `resource` parameter, defined by RFC 8707, must fully match a server named in the claim. With no claim, it may match any of the developer's servers. A trailing slash, the host's letter case and a default port are ignored when comparing.